**How to prepare for and complete Claude Academy's "Introduction to Evals"**

The Claude Academy course "Introduction to Evals" teaches you to build an eval, meaning a test on your own cases that gives you a number to decide from. These steps take you from preparation to the badge.

1. **Check your API basics.** Try calling the Messages API and reading what comes back. Anyone who can't yet do both should finish Claude Platform 101 before starting.
2. **Set up access.** Your own eval depends on a Claude Console account and an API key.
3. **Collect test material.** Gather real inputs for your prompt along with the expected answer for each.
4. **Check your policy if you use Google Cloud.** The lesson "Build a minimum viable eval" includes a judge, the part that does the grading. On Claude Models on Google Cloud (Google managed), your organization's policy must allow structured outputs, or that judge does not run.
5. **Work through the lessons.** The course follows Meridian, a fictional engineering consultancy. In three of the four main lessons, your job is to identify which line of Meridian's code, prompt, or workflow file handles each task. Don't search for a download link, because the course provides no script.
6. **Build your own eval.** After the lessons, apply Meridian's method to your prompt, using the account, key, and inputs from steps 2 and 3.
7. **Take the graded quiz.** A passing result earns your completion badge.